In a toy maker's internal viewer of claude.ai chats, each reply from Claude should show a small card for any document written or edited in that turn, with a title and a type icon. The first attempt guessed titles by scanning the reply text for headings.

No guessing is needed. The Compliance API's Get chat messages endpoint gives each message an `artifacts` array. An artifact is a versioned document, such as code or Markdown, that the assistant generated or updated in that response. One entry:

```json
{
  "id": "claude_artifact_01HqRsTuVwXyZa2BcDeFgH4J",
  "version_id": "claude_artifact_version_01KmNpQrSt3UvWxYz5AbCdEfG",
  "title": "Dashboard Requirements Draft",
  "artifact_type": "text/markdown"
}
```

The card takes its label from `title` and its icon from `artifact_type`. The array can be `null`, and code artifacts (ID prefix `cart_`) are not listed in it. Calls need Claude Enterprise and a Compliance Access Key with `read:compliance_user_data`.